**When our fallback logic hands a chat to another model, we've always sent a shortened history to the new one. Is that still right with Claude Haiku 4.5 and Claude Haiku 5.5 in the mix?**

Send the whole history instead. Whenever a router or fallback moves a Messages API conversation between models, the code should keep sending the full conversation. With these two models, the switch itself needs no trimming on your side. Going from Claude Haiku 4.5 to Claude Haiku 5.5 keeps the conversation's reasoning. Going the other way, the API drops Claude Haiku 5.5's thinking blocks (the content blocks that carry its reasoning) from requests to Claude Haiku 4.5 without an error. Other model pairs need their own check on whether reasoning survives the switch.